# One-time changes versus changes on every turn

How much reasoning a conversation loses on the Claude API depends on how often your code alters content ahead of thinking blocks. With a preserved-thinking model like `claude-opus-5-5` and invalid blocks being dropped, a lone change costs the blocks it invalidated, which are dropped on every subsequent request, and newer thinking survives. If the alteration recurs each turn, all earlier turns' thinking goes each time and the added expense comes back turn after turn. Evals on your own workload should therefore precede any reliance on the beta setting responsible, `thinking.block_binding.prefix_mismatch_behavior` with `"drop_block"` (header `thinking-binding-controls-2026-08-01`).